**Q: To work out where an incoming message in a remote session came from, I parse its first line of text in the Compliance API transcript. Is there a better way?**

Yes: key on `delivery`. The "Retrieve remote session messages" endpoint sets this field (PollEvent, SessionNotice, QueuedNotification, Unknown or null) on a message that the session received outside its own turns, with exceptions when the content could not be read, and leaves it null on other entries. The first text line is written for people reading the transcript, whereas every `delivery` value was recorded by the server at delivery and never taken from the message text. An entry holding several events has one text block per event, and `delivery` describes the first event that names a sender. More types may be added, so treat an unrecognized `type` as `unknown`.